Does every upload need an end date? A dance studio's developer is asking because the class handbook should stay available to Claude with no time limit, and the Java snippet she started from includes a line that sets a lifetime.

Setting an expiry on a Claude Files API upload is optional. In the Claude Java SDK, leaving `expiresInSeconds` off `FileUploadParams.builder()` uploads a file with no expiry. `FileMetadata.expiresAt()` returns an `Optional`, and for such a file it is empty:

```java
FileMetadata handbook = client.files().upload(
    FileUploadParams.builder()
        .file(Paths.get("/path/to/doc.pdf"))
        .build());
System.out.println(handbook.expiresAt()); // empty Optional
```

An empty result here means that no expiry was set, and her code should handle it as a normal case. She should call `client.files()` with no beta header, as shown, which needs SDK 2.56.0 or later.